The Security posture endpoint of Claude Platform's Compliance API returns the current results for one organization's security controls. It is reached with `GET`, and the organization is named in the path:

```
GET /v1/compliance/organizations/{organization_id}/security_posture
```

Exactly one organization is read per call. The reply is not paginated, so the full result arrives in a single response and the client has no further pages to request.